**Q: We run Claude Sonnet 5.6 and escalate hard chats to Claude Opus 5.6 partway through. Can I tidy up the transcript at the handoff, since it's a fresh model anyway?**

Leave the transcript alone. Earlier turns must stay unchanged when a conversation switches between models, too. Claude Sonnet 5.6 follows the same append-only rule as Claude Opus 5.6: when a thinking block is sent back, the Claude API checks that the `system` prompt, `tools`, and messages before that block haven't changed, and by default a failed check returns a "bound to a different conversation" 400 error. On Claude Opus 5.6, the check also covers thinking blocks that Claude Sonnet 5.6 produced before the switch. Pass the existing history along as it is and append new turns after it.